Getting around Anthropic's transfer restrictions, which void stock transfers that lack approval from the Board of Directors, is most likely what a certain kind of seller is attempting. The pitch usually concedes that an investor cannot invest in Anthropic directly, then promises that investing with the seller will secure access anyway. Anthropic identifies these sellers as investment funds that claim to offer indirect access to Anthropic stock.